**Brainlabs' skills auditor**

The "skills auditor" is a Claude-powered reviewer that the media agency Brainlabs built as a skill in its own right. It examines every other skill in the company's Claude Cowork library for duplication, overlapping instructions and token inefficiency, then proposes consolidations and rewrites. In Anthropic's case study, CTO Ben Vincent explained its origin: "We built it after versions 2, 3, and 4 of the library got unwieldy from over-enthusiastic agent creation across the company."